An `API Error:` line in Claude Code that carries a denial message, closing with administrator-written instructions or default advice to contact the administrators, means the organization's policy check rejected the request. Since the objection concerns what the request contains and not which model received it, Claude Code tries neither the same model again nor a fallback model. Versions before v2.1.239 could first re-send it in non-streaming form or on a configured fallback model. Administrators create this check with Inference hooks, a feature of Claude Enterprise.